`anthropic.APIConnectionError` is the exception in the Claude API Python SDK for an error that has no response. A network failure and a timeout are both examples. It differs from `anthropic.APIStatusError`, which covers cases where the API did send an error response. The example needs the latest SDK version:

```python
client = anthropic.Anthropic()

try:
    client.messages.create(
        model="claude-opus-5-6",
        max_tokens=1024,
        messages=[{"role": "user", "content": "Hello, Claude"}],
    )
except anthropic.APIConnectionError:
    print("Connection failed")
```

A connection that drops in the middle of a stream might not be caught by this branch.